**Auto-compaction by model in Claude Code cloud sessions**

Auto-compaction in a Claude Code cloud session, where the conversation is summarized to free up context, depends on the model. On Claude Haiku 4.5, Claude Sonnet 4.5, Claude Opus 4.5, and earlier models, the session can reach the context limit before it compacts. The same is true of Sonnet 4.6 and Opus 4.6 with extended context. On other models, the cloud session compacts automatically before the conversation fills the auto-compact window.